**Q: Our monorepo is enormous, and I want my TypeScript Agent SDK agent to locate files by a name pattern. Which built-in tool does that, and will the repo's size be a problem?**

That is the job of the `Glob` tool, which does fast file pattern matching and works with a codebase of any size. Its input type is small. `GlobInput` requires one string, `pattern`, and accepts one optional string, `path`.

```typescript
type GlobInput = {
  pattern: string;
  path?: string;
};
```

`Glob` matches files by pattern. For regex search, the SDK has a different tool, `Grep`, which is built on ripgrep.